Threaded discussions are meant to appear in the summaries produced by `summarize-channel`, a command in the partner-built Slack plugin from the anthropics/knowledge-work-plugins repository. To capture them, the command has Claude look at the channel messages it has read and, wherever a message carries a thread with replies, read that thread as well. The tool that Claude uses on those threads is `slack_read_thread`.